Terminology, as a section of brand guidelines generated by the Brand Voice plugin, gets a confidence rating based on where its terms come from. The plugin's scoring guide assigns High when terms are explicitly listed in a style guide or glossary. It assigns Medium when terms are consistently used in templates and calls, which is a pattern-based finding. It assigns Low when terms are observed in a single document or inferred from brand personality. Brand Voice is Tribe AI's plugin for Claude Cowork.